At a wholesale food distributor, agents place restocking orders through an internal service. The developer wants the signed tokens on those calls to last an hour. A self-hosted Claude Managed Agents server doesn't allow that: agent tokens live at most `15m`.

The setting is `agent_identity.token_lifetime` (`CMA_AGENT_IDENTITY__TOKEN_LIFETIME`). It is the time between a token's `iat` claim and its `exp` claim, and it defaults to `5m`. The lowest value is tied to another setting: `limits.mcp_call_timeout` plus `1m`. The developer can choose anything from that floor up to `15m`.

```yaml
agent_identity:
  token_lifetime: 10m
```

This example is valid only if `limits.mcp_call_timeout` is `9m` or less. A token that the server has already sent stays valid until its `exp`, so a longer lifetime also means that each sent token remains usable for longer.